Caylent Accelerate, the agentic delivery system from the AWS consultancy Caylent, splits its work three ways by design. "Deterministic scripts handle precision tasks," the Caylent team explained. "Claude handles everything requiring reasoning, judgment, or language, which is most of the work." The third share belongs to people: Caylent's engineers validate edge cases and the final output.